**Q: Where does Claude for Manufacturing actually keep what it knows about my plant?**

It keeps it on three private artifact pages, each titled with the company name:

- `Plant setup: <company>`, with the file `setup/plant-context.txt`
- `Plant rates: <company>`, with the file `setup/plant-rates.txt`
- `Open work: <company>`, with the file `setup/open-work.txt`, plus the `inquiries/` and `sourcing/` folders

The plugin's skills read and publish these pages with the artifact tools. In Claude Code the tool is `Artifact`, and in Cowork the tools are `mcp__claude-artifacts__*`. Either counts. An older page may hold the setup or rates file in Markdown, as `setup/plant-context.md` or `setup/plant-rates.md`. The skills are told to read the `.md` version when the `.txt` file is not there.